Three different statuses can come back when a retried request finds its work already done in the beta Claude Tag API, which serves Claude Enterprise organizations only. `404` follows a `DELETE` of something already gone. `409`, carrying `domain_already_exists` or `credential_already_exists`, follows re-adding an identical domain entry or credential, and no duplicate appears. `200` with the existing Bundle target follows attaching a Bundle again. All three are safe repeats, a property of every change except creating a Bundle.